The wait tool and the bash tool are examples of tools that aren't custom tools in the Claude Messages API, and calls to them can't be async. Giving such a call a running result triggers the 400 error `only when the call's tool is a custom tool that the request defines`. To repair the conversation, replace that call's results in `messages` with one final result. As with any tool call, that result is sent once the tool has finished.